An overall macro-rates assessment, 2-3 sentences long, comes first on the dashboard, and the detail on each component follows it in clearly labeled sections. Those components are a macro summary table, the yield curve with its slope metrics, a real rate decomposition, a table of swap spreads and the historical context. This is the output format prescribed to Claude by `/macro-rates`, a command of the partner-built LSEG Financial Analytics Plugin in Anthropic's anthropics/financial-services repository.